**Finding a worked example for a Zoom Video SDK for Windows feature**

A developer who needs to inject custom video (a virtual camera) or custom audio (a virtual mic), or to capture YUV420 frames or PCM audio, has a dedicated example for each task. Other examples show joining a session with JWT auth, displaying video through the Canvas API, controlling cloud recording, sending command channel messages, and producing live transcription and captions. Viewing remote screen shares has its own example because share subscription differs from video subscription. All are bundled with the `video-sdk/windows` skill of the partner-built Zoom plugin in anthropics/knowledge-work-plugins.